A developer choosing a model for an agent that reports its findings between tool calls can pick from `claude-sonnet-5-5`, `claude-sonnet-5-6`, `claude-opus-5-5`, `claude-opus-5-6`, `claude-fable-5`, `claude-fable-5-1`, `claude-fable-5-2`, `claude-mythos-5-1` and `claude-mythos-5-2`. These are the models that support progress updates, Claude's short user-facing notes. Showing them on the Messages API takes the beta `thinking-display-updates-2026-08-18` and a `thinking.display` value of `"updates"`.